A product manager for a coding tutor asks for one dashboard number: the share of answers that came from Claude Opus 4.8 rather than Claude Fable 5. The backend uses server-side fallback (beta `server-side-fallback-2026-06-01` on the Claude API or Claude Platform on AWS), in which the API retries classifier-blocked turns on the second model.

The dependable signal is `response.usage.iterations`, the per-attempt usage record. If any entry has `type` equal to `"fallback_message"`, a fallback model served that turn. In the Anthropic Python SDK:

```python
def served_by_fallback(response):
    iters = getattr(response.usage, "iterations", None) or []
    return any(
        (i.get("type") if isinstance(i, dict) else getattr(i, "type", None))
        == "fallback_message"
        for i in iters
    )
```

Counting `fallback` content blocks would undercount. Sticky-served turns, which go straight to the fallback model because an earlier turn in the conversation fell back, contain no such block, but the function above still catches them.